**Prices times token profile, written down in advance**

Which Claude tiers deserve a row in a cost-reduction grid can be judged before running them. Take the billed-token profile of the workload at low effort, multiply by each tier's token prices, and the result is a projected low-effort cost per tier. The effort level of the profile has to match the cell being projected. Whatever is concluded, along with the evidence behind it, goes into the search's pre-registration. This step is the cost-plausibility screen, and it gives "cost-plausible" its meaning.